Anthropic's retention terms are sometimes the wrong place to learn how Claude data is kept. When the cloud provider processes the data, its own data retention and compliance policies hold the answer, including any counterpart to Anthropic's zero data retention (ZDR) or HIPAA readiness. Two platforms work this way: Amazon Bedrock and Claude Models on Google Cloud (Google managed). A developer calling Claude through either one should read that platform's policies.